**Session won't start an eleventh workflow run. Self-hosted Claude Managed Agents. Which knob do I raise?**

None, because you are already at the top of the range. The limit comes from `workflows.max_open_runs` (`CMA_WORKFLOWS__MAX_OPEN_RUNS`), the number of dynamic workflow runs that a single session can have open. Its default is `10`, and `10` is also the largest value it accepts. Once a session has that many runs open, the server refuses to start another one.

You can only move the setting downward, to a minimum of `1`. The cap counts open runs within one session, so it is separate from the settings that limit how many agents a run can start.